**Thomson Reuters and Claude: stages of adoption**

Anthropic's customer case study describes how Thomson Reuters brought Claude into its products, including its AI platform CoCounsel. The stages below follow the order of that account.

**1. The need.** Thomson Reuters wanted users to discover more easily the knowledge of its 3,000+ subject matter experts and more than 150 years of authoritative content. Any AI solution had to do this without falling short of strict accuracy and reliability requirements.

**2. The evaluation.** Extensive testing against automated and human expert benchmarks led the company to select Claude. Its decision to run Claude in Amazon Bedrock rested on Anthropic's focus on safety, Claude consistently meeting the company's rigorous standards, and Bedrock's enterprise advantages.

**3. The deployment.** Thomson Reuters placed different Claude models across its product suite. Claude 3 Haiku handled rapid processing, while Claude 3.5 Sonnet took on more complex analysis. The company also adopted Claude features such as prompt caching, which reuses repeated prompt content, for efficient processing.

**4. The exploration.** At the time of the case study, Thomson Reuters was exploring agent frameworks for complex tax workflows. It was also looking at computer vision to help editorial teams curate content more efficiently. CTO Joel Hron said the editorial workforce spends significant time building and curating content and that he saw "tremendous potential to accelerate these processes with Anthropic's computer vision and tool use capabilities."

**5. The acquisition.** Thomson Reuters had recently acquired Materia AI. The case study said the deal would help drive these innovations by bringing agentic AI to CoCounsel for Tax, Audit, and Accounting customers.